Being in force does not settle whether a cross-border transfer framework can be relied on. One framework has been in force since July 2023 yet is subject to Schrems III litigation, which means its continued validity should be confirmed before reliance. That framework is the EU-US Data Privacy Framework (EU-US DPF), and the caution comes from the Privacy Currency Watch, current as of May 2026, in the privacy-legal plugin of Anthropic's claude-for-legal repository.